**Counting Claude Academy course completions correctly**

A report of who finished a Claude Academy course should count only enrollments marked `completed`. Signing up gives `enrolled`, starting a lesson gives `in_progress`, and withdrawing from the course gives `withdrawn`. If a value outside these four turns up, code should handle it as not completed. The value to read is `status.type` on each Academy Enrollment from `GET /v1/organizations/academy/enrollments`, the Claude API's List Academy Enrollments endpoint. Calling it takes an Admin API key scoped `read:academy` in a Claude Enterprise organization that has not enabled HIPAA readiness.

```json
"status": {
  "type": "withdrawn"
}
```